Before a small tour company lets its staff add a railway tool to Claude, the office manager wants to know who built it and whether anyone has checked that the developer is who they say they are.

The RailCore listing in the Claude marketplace answers both questions. The plugin is made by RailCore and carries the developer tier Verified. According to the marketplace, "Verified plugins come from developers whose identity Anthropic has verified." The label therefore concerns the identity of the developer behind RailCore, which is the check the manager asked about. The listing also files the plugin under two categories, Travel and Trips. RailCore gives live Indian Railways answers in Claude, such as running status, fares and seats.